**Claude Fable 5.2 is cheaper per token, so cranking our coding agent up to `max` effort should be a safe bet, no?**

Measure before you commit. In an agentic coding product at higher effort levels such as `xhigh` and `max`, Anthropic observed Claude Fable 5.2 starting subagents to review its own work. Given the same tasks, Claude Fable 5.1 didn't do that.

Subagents can account for a large part of what a session costs. So although Claude Fable 5.2 lists at $8 USD per million input tokens and $40 USD per million output tokens, against $10 USD and $50 USD for Claude Fable 5.1, the rates alone don't tell you the session total. Re-run your effort sweep on your own evals and set a new cost baseline.